**What `parallel()` returns**

`parallel()`, the sample Python function for concurrent LLM calls in the Claude Cookbook "Basic workflows" notebook (December 19, 2024, not production code), returns one separate result per input, ordered like the input list. It submits a future for each input and collects them in that sequence:

```python
futures = [executor.submit(llm_call, f"{prompt}\nInput: {x}") for x in inputs]
return [f.result() for f in futures]
```

Here `executor` is a `ThreadPoolExecutor` and `llm_call` makes the LLM call. In the stakeholder example the analyses come back as Customers, Employees, Investors, Suppliers and are printed in turn, with no step that merges or synthesizes them.